**The prompt after auto mode blocks a command**

Auto mode in Claude Code can block a command, and the prompt that follows a block was improved in version 2.1.353 on December 18, 2026. It began to show Claude's description of the command. It also came up only when auto mode gave a reason for the block.